**The prefix check when returning to a model that accepts system messages**

The prefix check, part of preserved thinking on models such as Claude Opus 5.5, fails a thinking block when the `system`, `tools`, or messages before it have changed. It matters after a detour to a Claude model that rejects `role: "system"` messages. Once back on a model that accepts them, send the full stored history with the original system prompt and tools, or the request can get a 400 error. On the Claude API, the check skips models without preserved thinking and their blocks, so temporary changes made for them are safe.